When several Sentry issues need analysis in Claude Code, they can be analyzed in parallel by an agent that ships with the Sentry plugin, the Claude Code plugin that connects to a user's Sentry environment for error monitoring and debugging. The agent that handles this parallel analysis of multiple issues is named issue-summarizer.